**I assumed that anything listed in the official MCP Registry has had its code audited by the registry team. Is that right?**

No, that assumption is mistaken. The MCP Registry, which is in preview, concentrates on two jobs. One is namespace authentication: only the legitimate owner of a GitHub account or domain can publish under a matching name such as `io.github.username/server` or `com.example/server`. The other is hosting metadata about Model Context Protocol (MCP) servers in the `server.json` format. For security scanning of the actual server code, it relies on the broader ecosystem, meaning package registries like npm, PyPI and Docker Hub, plus downstream aggregators and marketplaces. A listing ties a server to the owner of its namespace, while checks on the code come from those other parties.